**When Claude runs `validate_form.py` from my Agent Skill, what actually gets counted as tokens?**

Only what the script outputs. Claude executes the bundled script through bash, and the code inside `validate_form.py` never loads into the context window. A successful run might return "Validation passed", and a failed one a specific error message; that returned text is what consumes tokens.

Compare this with the alternative, where no script is bundled and Claude generates equivalent validation code during the task. In that case the code itself has to be written out as tokens. Running a script that already exists on the filesystem avoids that, which makes bundled scripts far more efficient for operations your Skill performs repeatedly.